**Worked Example: Running dpa-review on a GLBA-Covered Agreement**

Suppose a customer's Data Processing Agreement (DPA) covers consumers' financial account data, and counsel invokes the dpa-review skill from the privacy-legal plugin in Anthropic's claude-for-legal repository:

```
/privacy-legal:dpa-review customer-dpa.pdf
```

Financial account data triggers the skill's GLBA / Reg P overlay, so Claude is instructed to look for four items. The first is a restriction on sharing "nonpublic personal information" consistent with 15 U.S.C. § 6802(a)-(c) and Reg P, barring sharing for marketing to non-affiliated third parties without opt-out / opt-in. The second is safeguards language aligned with the Safeguards Rule, 16 C.F.R. Part 314. Incident notification that reaches FTC/OCC timing, where applicable, is third. Last is a clean carve-out that keeps a CCPA § 1798.145(e) exemption from accidentally waiving GLBA-level obligations.

An argument that the agreement is "exempt" from CCPA does not end the inquiry. The skill treats the federal overlay as usually the controlling substantive restriction, so the exemption shifts the governing framework to GLBA and the GLBA restrictions still apply.

Claude is told to research and cite the currently operative provision, and any missing item goes into the deal-breakers list beside GDPR and state-privacy gaps. Had no federal category applied, the memo would instead say "no federally-regulated data categories identified; sectoral overlay n/a", showing the reviewing attorney that the check ran.

Citations drawn from model knowledge are tiered. Subsection letters, clause or paragraph numbers and volume/page references get `[verify-pinpoint]`, the highest fabrication risk, always checked against a primary source. Implementing regulations, regulator guidance, thresholds and effective dates get `[verify]`. Stable references such as GDPR Art. 28 get `[settled]`, which is lower priority but still verified before filing.